A fixed ten-minute sleep sits in the provisioning job of a utility-outage notice writer, between registering a new city client and routing its prompts to Claude. The developer would like a real signal in place of the guess.

The signal is on the client's user profile, the per-customer record (ID starting with `uprof_`) used by Enterprise Frontier Safeguards (EFS) on Claude Models on Google Cloud (Google managed). EFS is in beta, labeled Preview by Google Cloud. Before sending requests, the job retrieves the profile with the Python SDK:

```python
client = anthropic.Anthropic()
profile = client.user_profiles.retrieve(profile_id)
print(profile.programs)
```

The field to read is `programs.efs.status`, written `Programs.Efs.Status` in C# and Go.

- `active`: requests can be sent, beginning with a test.
- `pending`: check again later.
- `rejected`: that end customer can't use EFS.